Yusuf, a technical writer documenting his company's Zoom integration, runs a spell checker over a list of error names and it flags one near the end. He wonders whether he copied it wrongly.

His copy is faithful. The RTMS data-types reference in the partner-built Zoom plugin for Claude spells code 43 as STATUS_INVALID_MEDIA_TRANSCRIPT_SROUCE_LANGUAGE, with "SROUCE", and describes it as an invalid transcript source language. It is the last entry in that reference's RTMS_STATUS_CODE table, the Zoom RTMS enum of result codes. The three before it are 40 STATUS_INVALID_RTMS_SESSION_ID for an invalid RTMS session ID, 41 STATUS_INVALID_CLIENT_READY_ACK for an invalid client ready ack (the client's message that it is ready to receive media) and 42 STATUS_INVALID_EVENT_SUBSCRIBE for an invalid event subscription payload. Yusuf keeps the spelling so that his table matches the reference.